A freight insurer gives its staff Claude through a Claude Enterprise organization. Its security engineer has built a rules service and wants it to approve requests up front. Today she reads logs the next morning, after Claude has already answered.

Inference hooks fit this goal. They send the items an organization selects to an AI security server that the organization picks, which here is her rules service. Each item waits for a verdict, allow or deny, before Claude processes it, so the decision comes first rather than afterward. By default the checked items are prompts and tool calls. If she later wants attachments covered as well, a beta capability extends Inference hooks to uploaded files and to their Microsoft Purview sensitivity labels, also called MIP labels.